**Q: One of our calls to Resend isn't doing what I expected, and I want to see exactly what we sent and what came back. I've heard the Claude connector can show the whole request and response. Is that so?**

Yes. The Resend connector in the Claude marketplace has a Logs capability that can list Resend API request logs and inspect them. The inspection includes the full request body and the full response body. For your problem, you could ask the AI agent in natural language to list the API request logs, inspect the entry for the call in question, and show you the body that was sent alongside the body that Resend returned.